Diego has just inherited a cooking school's media account from a colleague who left, and he has no idea what is in it or how heavily it is used. His first job is an inventory. The school keeps its media in Cloudinary, whose connector in the Claude marketplace lists four listing tools and one usage tool:

```
list-images
list-videos
list-files
list-tags
get-usage-details
```

Images, videos and files each have their own listing tool, so Diego's inventory splits naturally into three passes. The `list-tags` tool covers the tags on the account, which is where he might find how his predecessor labeled things, and `get-usage-details` is the entry for usage information.